An IT administrator at a logistics firm keeps an inventory of what each connected app can do. When the finance team asked to link its BILL account to Claude, he needed a count of the operations involved and a way to sort them.

The BILL integration for Claude provides ten tools, which are the named operations that Claude can call. Each name begins with a prefix that places it in one of three groups. Six tools start with `payables_`, two start with `receivables_`, and two start with `spend_`. The groups correspond to the three areas that BILL's Claude marketplace listing says the connection makes visible: payables, receivables and spend. A name such as `payables_list_bills` or `spend_list_budgets` shows its group at the front, so the administrator records three rows with counts of six, two and two.